**How to find the upgrade instructions for version 2 of the Anthropic CLI**

The Anthropic CLI is a command-line interface, meaning a tool operated by typing commands in a terminal. Its repository is `anthropics/anthropic-cli`. Anyone upgrading it to version 2 should follow the migration guide, which is published in the Claude API docs.

1. Confirm that the tool being upgraded is the CLI from `anthropics/anthropic-cli` and that the target is version 2.
2. Open the Claude API docs and find the migration guide for the CLI.
3. Follow that guide to carry out the upgrade.

Step 2 involves two different places. The CLI's repository is `anthropics/anthropic-cli`, but the instructions for moving to version 2 are in the Claude API docs. The repository's own note on migration is a single sentence that sends readers to those docs.